**When a remote machine filters Claude Desktop's SSH commands**

Some machines put something between an SSH login and your shell: a session recorder, a command filter or a `ForceCommand` wrapper. If it rejects the commands that Claude Desktop sends before the shell ever runs them, the remedy belongs to the machine's administrator, whom you ask to pass your account's commands unfiltered. This advice applies to a remote setup failure, such as `Setup didn’t finish`, that carries the code `[LINE_NOT_RUN]` in square brackets. With that code, carry out whatever checks Desktop's message lists.